**Rerunning an import that stopped halfway**

A school district's systems technician, Gareth, was inviting staff from a roster when his laptop lost its connection. He reran the whole file, and many rows came back rejected.

The Claude API's Create Invite endpoint, `POST /v1/organizations/invites`, uses two separate 400 errors for duplicates. Each appears as the value of `error.details.error_code` in the response body.

The code `already_member` means that the email address already belongs to a user in the organization, and the error message names that user. The code `invite_already_exists` means that a pending invite already exists for the address, and the message names that invite.

Gareth sorts his rejected rows by these codes. Staff marked `already_member` have joined and need no invitation. Staff marked `invite_already_exists` have an invitation that is still pending, so he reminds them to accept it.